**Capping effort level for a team in Claude Enterprise**

To stop members of a custom role from selecting an effort level above a chosen maximum on a given Claude model, an Enterprise admin opens Organization settings > Roles, selects the role and goes to its Models tab. Without configuration there, new roles may use any effort level. The limit is applied one model at a time by clicking the gear icon beside the model and choosing a level.